A low alignment rate calls for two checks: whether the chosen genome matches the species that was sequenced, and whether FastQC shows adapter contamination. Failed detection of strandedness has a different fix, which is to state it explicitly by passing `--strandedness reverse`. Both recommendations are made for the nf-core/rnaseq pipeline by the reference page, written for version 3.22.2, in the nextflow-development skill of Anthropic's Bio-Research plugin.